A chat message from the cloud team at a parking-payments startup lists several identifiers with no labels: a 12-digit number, a project number, a project ID and two Azure values. The developer has to decide which ones Anthropic wants.

In the Verification Portal, open https://portal.anthropic.com/linked-accounts, click **Link account**, select the cloud, enter the ID and click **Next**. Each cloud takes something different:

| Cloud | What to enter |
|---|---|
| AWS | The 12-digit account ID |
| Google Cloud | The project ID, not the project number |
| Microsoft Azure | The subscription ID and the directory (tenant) ID |

The project number stays out of the form, although the portal lists a Google Cloud project by its project number after linking. For Azure, one value is not enough, so the developer asks the cloud team to label which is the subscription and which is the directory.